**Code review: cost settings for a Claude API code-review agent**

The change under review tries to cut spend for an agent that reviews pull requests through the Claude API. It lowers `max_tokens`, the cap on response length, to a tight value and adds "be brief" to the prompt.

**Comment 1: restore the cap.** A smaller cap makes attempts cheaper without making finished reviews cheaper. Anthropic measured this in coding runs, where a tight cap truncated a large share of attempts and few of those were solved. Spending per attempt fell, solves fell in proportion, and cost per solved task stayed no better. For agentic work like this, use 64,000, which is also the published starting point at `xhigh` or `max` effort, and stream the response. If one cut-off attempt is costly here, go up to the model's maximum output. Should the Effort documentation recommend a `max_tokens` value for our target model, use that value in place of 64,000.

**Comment 2: replace "be brief" with a format.** Visible responses get shorter when the prompt specifies the exact output shape, ideally with an example:

```
Report each finding on one line: file, line number, problem.
Example: parser.py, 42, unclosed file handle
If you cannot proceed with the review, output <CANNOT_REVIEW>.
```

**Comment 3: register the sentinel.** Add `<CANNOT_REVIEW>` as a stop sequence, a string that ends generation when emitted. It then works as a content-aware early exit, so the model stops rather than spending tokens explaining why it could not continue.